A security company builds a tool that reviews large collections of code for weaknesses. Its developer sees batch prices for Claude Mythos 5.2 and plans to drop the model name into the nightly job, assuming any account can use it.

Claude Mythos 5.2, Claude Mythos 5.1 and Claude Mythos 5 have limited availability. Only organizations verified through Anthropic's verification programs can use them. The Cyber Verification Program is one such program. To request access, an organization applies to the program that covers its use case.

The step before any coding is therefore that application. For a verified organization, the Message Batches API, which processes requests asynchronously at half the standard price, charges $4 / MTok (million tokens) input and $20 / MTok output for Mythos 5.2, and $5 / MTok and $25 / MTok for Mythos 5.1 and Mythos 5.